At a real estate agency, virtual home tours run over video on the company's site. Daniel, who maintains it, wants the page to react when an agent gets into the call, when the call ends and when someone changes how the video is displayed.

The Zoom Video SDK UI Toolkit offers event listeners for these moments. The ui-toolkit skill of the partner-built Zoom plugin, in Anthropic's knowledge-work-plugins repository, lists `onSessionJoined()` for a successful join, `onSessionClosed()` for the session ending, `onSessionDestroyed()` for the UI Toolkit being destroyed, and `onViewTypeChange()` for a change of view mode. For events from the underlying Video SDK, `on()` subscribes, and `off()` unsubscribes from events.

The session listeners take a callback:

```javascript
uitoolkit.onSessionJoined(() => console.log("Joined"));
uitoolkit.onSessionClosed(() => uitoolkit.destroy());
```

The skill says never to skip the `onSessionClosed` cleanup.